The effort parameter, which controls how many tokens Claude spends responding, is stable on the Claude API, Amazon Bedrock, Amazon Bedrock (bedrock-runtime), Claude Platform on AWS, Claude Models on Google Cloud (Anthropic managed), Claude Models on Google Cloud (Google managed) and Microsoft Foundry. The feature is eligible for zero data retention (ZDR), although restrictions apply to Covered Models.